Code that touches the beta Sessions, Vaults, Agents, Environments, Deployments, Deployment Runs, Dreams, Memory Stores, or User Profiles resources is where most missing single-member enums turn up after an upgrade to Claude API C# SDK v13 or Go SDK v2 (API version `2026-10-21`). Almost every removed enum belonged to a required `Type` there, under `Anthropic.Models.Beta` in C# or `client.Beta` in Go. C# now has the constructor populate a `JsonElement`, while Go draws the field's type from `shared/constant`. The pattern in each language copies the existing behavior of `TextBlockParam.Type`.